A sales analyst's spreadsheet has a tab that shows live order data from BigQuery. She asks Claude to find the weakest region, and the request goes nowhere, although similar questions work on her other tabs.

The tab is a Connected Sheets tab, meaning it holds live BigQuery data. In Google Sheets, Claude for Google Workspace (the beta Claude sidebar on Pro, Max, Ultra, Team, and Enterprise plans) cannot read or edit Connected Sheets tabs. The workaround uses Google's own menu: she goes to Data, Data connectors, Extract to pull the rows into a regular tab first. She then points Claude at that regular tab, where it can answer questions about the numbers, write formulas, and clean up the data.